**Q: I keep seeing "skills" mentioned in Claude. Is that just a fancy name for a saved prompt?**

A skill holds more than a prompt. In Claude, a skill is a folder of instructions, scripts, and resources, and Claude loads that folder dynamically to perform better on a specialized task. The purpose is repeatability: a skill teaches Claude how to complete a specific task the same way each time.

Typical uses include creating documents that follow your company's brand guidelines, analyzing data with your organization's specific workflows, and automating personal tasks. If you have a job that should follow a set procedure whenever it comes up, a skill is how you package that procedure for Claude.